**The Claude Tag Bundle target object**

A Bundle target records one attachment of a Bundle, a named set of access, in the Claude Tag API (beta, Claude Enterprise only). Its ID starts with `btgt_`. Type `slack_channel` comes with a `slack_channel_id` (`slch_...`), and type `slack_workspace` comes with a `slack_workspace_id` (`slws_...`). A workspace target also covers the workspace's channels. Targets don't show all of Claude's access.

```json
{
  "type": "slack_workspace",
  "id": "btgt_011CZkZuMc3dVk7xQpGw9StZ1CZkZxRe6gTk9uNyVs4adJ",
  "slack_workspace_id": "slws_011CZkZnWa7xPc3uJfZe5LgT",
  "created_at": "2026-09-12T08:17:02Z"
}
```